An advisor who wants help preparing for client meetings, handling the follow-up afterward, and pulling briefs together from tools already in use can find a plugin for those jobs on the Claude marketplace. Both Claude and Claude Code are named as products it works with. The plugin is called Financial Advisors, and its page is claude.com/marketplace/plugins/financial-advisors.